A private equity principal has asked a colleague for a company profile and wants to glance at it quickly, see which figures went in, and still have a slide file for the deal materials. The `/one-pager` command of the Investment Banking plugin, in Anthropic's anthropics/financial-services repository on GitHub, ends its workflow by delivering three things.

The first is the one-pager itself, a single-slide company strip profile, as a PowerPoint file (.pptx). The second is an image preview, provided for quick review. The third is a summary of the key data points included on the slide. The principal can look over the image and the summary first, then open the .pptx file when it is time to place the profile in the deal materials.